All-or-nothing is the rule for deferring a computer use or browser use client toolset in the Claude Messages API, because tool search handles the toolset as a single definition when loading and expanding it. Enabled member tools that disagree trigger an `invalid_request_error`, and an entry-level setting triggers the same error. The setting is `defer_loading`, written in each member's `configs` value in the form below and repeated identically for every enabled member:

```json
"screenshot": { "defer_loading": true }
```